A simple text reply streamed from the Claude API over raw HTTP unfolds in six steps. The message opens with its metadata, a text block begins, text arrives incrementally, the block finishes, message-level updates such as the stop reason and usage follow, and the message ends. The Server-Sent Events for those steps are, in sequence, `message_start`, `content_block_start`, `content_block_delta`, `content_block_stop`, `message_delta` and `message_stop`.